**Data retrieval in the Microsoft 365 connector for personal accounts**

Claude's Microsoft 365 connector, when linked to a personal Microsoft account on a Free, Pro, Max, or Ultra plan, retrieves data on demand and doesn't cache file content. Copies can still leave Microsoft 365: for some files and email attachments, Claude can request the original through the connector and save a copy in the cloud environment or on the computer where Claude is running. That capability is rolling out gradually and isn't available to everyone.